**Which Claude Desktop download do I need? I have an Intel Mac at home and an ARM laptop running Windows 10 at work.**

For the Mac, take the one macOS download. It is a universal build, so it runs on both Intel and Apple Silicon and you don't have to choose by chip.

The laptop is the special case. The standard Windows download of Claude Desktop covers x64 processors, and it covers ARM64 on Windows 11. Windows 10 with an ARM64 processor falls outside that, and Anthropic offers a separate ARM64 installer for exactly this combination. Use that installer on your work machine. If the same ARM laptop ran Windows 11, the standard Windows download would be the right one.